**`MessageCountTokensParams.Tools` (Claude API, C# SDK)**

`MessageCountTokensParams.Tools` receives the tool definitions that accompany a token count made with `client.Messages.CountTokens`. Its union type, meaning a type that holds one of several alternatives, is `MessageCountTokensTool`. The similarly named `MessageCreateParams.Tools`, used when creating a message, is built on `ToolUnion` instead. The two properties therefore do not share a union type, and the C# compiler flags the difference wherever it has an effect on the code.

| Property | Union type |
|---|---|
| `MessageCountTokensParams.Tools` | `MessageCountTokensTool` |
| `MessageCreateParams.Tools` | `ToolUnion` |